Priyanka is building an internal dashboard for a publishing company that should show each workspace's history with clearance programs: when it was assigned, when that changed and when the assignment ended.

Two activity types in the Claude Compliance API feed (`GET /v1/compliance/activities`) cover that history. When a workspace's clearance program assignment is created or updated, the feed records `platform_clearance_workspace_program_request_set`. When the assignment is removed, it records `platform_clearance_workspace_program_request_cleared`.

```
GET /v1/compliance/activities?activity_types[]=platform_clearance_workspace_program_request_set&activity_types[]=platform_clearance_workspace_program_request_cleared
```

Both types include `program_slug`, the clearance program's identifier, along with `workspace_id`, so she can group rows by that pair. Her parser should expect `opt_decision`, which tells whether the workspace is opted in or out of the program, on the "set" activity only.